**Q: Env vars for zoom-chatbot-claude-sample?**

Four environment variables configure zoom-chatbot-claude-sample, Zoom's Team Chat chatbot that uses Anthropic's Claude for its responses. The samples reference in the Zoom plugin for Claude lists them like this:

```bash
ANTHROPIC_API_KEY=your_api_key_here
ZOOM_CLIENT_ID=...
ZOOM_CLIENT_SECRET=...
ZOOM_BOT_JID=...
```

One of them, `ANTHROPIC_API_KEY`, is on the Anthropic side and holds your API key in place of the `your_api_key_here` placeholder. The other three carry the `ZOOM_` prefix: `ZOOM_CLIENT_ID`, `ZOOM_CLIENT_SECRET` and `ZOOM_BOT_JID`. The sample itself is a Node.js project hosted at github.com/zoom/zoom-chatbot-claude-sample.